**One beta list or several? I'm trying to map where the 4.5-generation Claude models can interleave their thinking on Google-managed Google Cloud and Foundry.**

There are two different lists for interleaved thinking (reasoning between tool calls) on the Messages API. Claude Models on Google Cloud (Google managed) and Microsoft Foundry (hosted on Anthropic) each have both Claude Opus 4.5 and Claude Haiku 4.5 in beta. Microsoft Foundry (hosted on Azure) has just Claude Haiku 4.5, and Claude Opus 4.5 is absent there.

The condition is the same wherever the beta is offered. These models interleave only with extended thinking, which is deprecated, combined with the beta header `interleaved-thinking-2025-05-14`.